**Anatomy of a Caption in the Zoom Video SDK for Windows**

The live transcription example that ships with the partner-built Zoom plugin, in Anthropic's knowledge-work-plugins repository, wraps the feature in a C++ class named `TranscriptionManager`, constructed with an `IZoomVideoSDK*`. Two of its members deal with captions: `OnMessageReceived`, which unpacks each one, and `SetMessageHandler`, which registers the application's own function.

A caption arrives as an `ILiveTranscriptionMessageInfo*`. Its `getSpeaker()` method yields an `IZoomVideoSDKUser*`, whose name comes from `getUserName()`. The words are returned by `getMessageContent()` as a `const zchar_t*`, and `getTimeStamp()` supplies the time. The example guards against null in three places: the info object, the speaker and the text.

These values are copied into a plain struct:

```cpp
struct TranscriptionMessage {
    std::wstring speakerName;
    std::wstring text;
    bool isFinal;
    unsigned long long timestamp;
};
```

The `isFinal` field is computed from the message type. A caption counts as final when that type is the `Complete` operation:

```cpp
msg.isFinal = (info->getMessageType() ==
               ZoomVideoSDKLiveTranscriptionOperationType_Complete);
msg.timestamp = info->getTimeStamp();
```

Once the struct is filled and printed, the class hands it to a user-supplied handler, if one has been set. The handler's type is a `std::function`:

```cpp
using MessageCallback = std::function<void(const TranscriptionMessage&)>;
void SetMessageHandler(MessageCallback callback) { m_callback = callback; }
```

The handler is called for final and non-final captions alike, so it can test `isFinal` to tell them apart.